A backend developer has two terminals open, one for the database schema and one for the billing service. She keeps copy-pasting decisions between them and wonders whether subagents would save her the trouble.

In Claude Code, subagents and agent teams cover messaging within a single session or team. Her two terminals are separate sessions, so cross-session messaging is the fit: Claude discovers the other session with `ListAgents` and sends it text with `SendMessage`. She only types a prompt:

```text
Tell the billing session which columns we renamed
```

Messaging is on with nothing to enable from v2.1.224 on macOS, Linux and WSL 2, and from v2.1.234 on native Windows; same-machine messaging on providers such as Amazon Bedrock needs v2.1.248 or later. The features share a tool, so a permission deny rule on `SendMessage` also removes messaging to subagents and agent-team teammates.